**Forum thread: overnight curl script after dropping the API key**

**Question.** My shell script posts prompts to `https://api.anthropic.com/v1/messages` all night. I logged in with the `ant` CLI and replaced my key with the OAuth token, like this:

```sh
TOKEN=$(ant auth print-credentials --access-token)
# every request then sends: -H "x-api-key: $TOKEN"
```

My old `ANTHROPIC_API_KEY` is still exported. Is that what breaks it?

**Answer.** The exported key isn't affecting that line. `--access-token` always prints the token of the named or active profile, and a set `ANTHROPIC_API_KEY` doesn't override it. The key matters on the other route: if you load `ant auth print-credentials --env` for an SDK script, unset the key before the `eval`, because it wins over `ANTHROPIC_AUTH_TOKEN` when both are present.

Your script has two other faults. The first is the header. An OAuth token goes on `Authorization: Bearer`, not on `x-api-key:`, and that holds for curl and httpx alike. The documented request sends it with two more headers and no OAuth beta header:

```sh
-H "Authorization: Bearer $(ant auth print-credentials --access-token)" \
-H "anthropic-version: 2026-10-21" \
-H "content-type: application/json"
```

The second is timing. You read the token once, it is short-lived, and nothing updates the variable afterwards. A job of that length must run `print-credentials` again before expiry. The command refreshes the token itself when needed, so the inline substitution above, evaluated on each request, covers it.